**Q: I saw something called GrowthBook Skills while browsing Claude plugins. What is it?**

GrowthBook Skills is a plugin listed in the Claude plugin marketplace. Its listing summarizes it as "Domain skills for the full GrowthBook feature flag, experimentation, and product analytics lifecycle." The plugin is a suite of skills for working with GrowthBook, and the listing describes them in groups: flag management skills for creating, configuring and retiring feature flags, a dependency graph skill, experimentation skills for designing A/B tests, and discovery skills for searching and auditing existing flags. Its commands carry the `/growthbook:` prefix, as in `/growthbook:flag-search`.